A high school counselor's slides for parents' night are twelve pages of titles and bullets. She suspects nobody will remember them and wants to know what else a slide can look like.

The pptx skill in Anthropic's anthropics/skills GitHub repository, which Claude uses to create and edit presentations, holds that text-only slides are forgettable. It says every slide needs a visual element: an image, a chart, an icon or a shape. It offers four layout options:

- Two-column, with text on the left and an illustration on the right
- Icon + text rows, each with an icon in a colored circle, a bold header and a description below
- A 2x2 or 2x3 grid, with an image on one side and content blocks on the other
- A half-bleed image, filling the left or right side, with content overlaid